**Params or fork: two routes to new `system`, `tools` or fixed fields**

`thread.params` and `thread.fork()` (Python names) are the Claude SDK helper's ways around a limit of message threads (beta): once a thread has a response, `system`, `tools` and fixed fields can't change on it. With the params, you start a new thread that has the new values. With a fork, you update the copy before its first turn:

```python
copy = thread.fork()
copy.update(...)
```

A fork keeps the thinking blocks. For a `system` or `tools` change on a model with preserved thinking, choose the params and leave the thinking blocks out.